Delete External Key is an endpoint in the beta organization part of the Claude API. Its route is `DELETE /v1/organizations/external_keys/{external_key_id}`, and it deletes the external key config identified in the path. The deletion has one precondition: when any workspace still references the config, the Claude API rejects the request. A config can therefore be deleted only once no workspace references it.

```
DELETE /v1/organizations/external_keys/{external_key_id}
```